After reviewing token usage, the owner of a Claude Enterprise organization decides that nobody should launch the hours-long Claude Code runs used for migrations, audits, and codebase-wide bug hunts for now. She has started editing custom roles one at a time, but there is a quicker way. Those runs are Claude Code dynamic workflows, which are on for the whole organization by default and can be disabled organization-wide in either of two ways.

The first is managed settings. Add this entry to `managed-settings.json`:

```json
{
  "disableWorkflows": true
}
```

The second is in the admin interface: an owner goes to Organization settings > Claude Code and toggles Workflows off. A feature disabled at the organization level can't be granted by any custom role.